**What does the token counting call return in C#?**

*I want to log the input size of each support transcript before deciding whether to send it to Claude Opus 5.6. I gather the API can measure it, but what do I call, and do I get back an `int`?*

You get an object with a `long` inside it. The Claude C# SDK method is `client.Messages.CountTokens`. It accepts a `MessageCountTokensParams`, where you set `Model` and `Messages`, and it returns a `MessageTokensCount`. Read the number from its `InputTokens` property:

```csharp
MessageTokensCount result = await client.Messages.CountTokens(new MessageCountTokensParams
{
    Model = "claude-opus-5-6",
    Messages = [new UserMessageParam { Content = transcript }],
});
long tokens = result.InputTokens;
```

In this snippet `client` is your `AnthropicClient` and `transcript` is a string. Declare the logging field as `long` to match the returned value.